While reviewing a colleague's pull request, Demetrius, a backend developer at a travel booking startup, notices that the reply to a key removal call carries the same identifier twice under different names. He has to decide which one the code should read. The object is the Claude API's `ExternalKeyDeleteResponse`, returned when an external key config is deleted with the beta endpoint `DELETE /v1/organizations/external_keys/{external_key_id}`. It has both `external_key_id` and `id`, and each is a string with the ID of the deleted External Key. The `id` field is deprecated, and the reference says: "Use `external_key_id` instead; `id` always has the same value." Because the values always match, the change Demetrius requests alters nothing in the result:

```python
# before (deprecated field)
deleted = response["id"]
# after
deleted = response["external_key_id"]
```